**Q: My script dies with an error when I use `AnthropicAWS()` for Claude Platform on AWS. Won't it just default to some region and workspace?**

It won't. The client (in beta) looks in the environment for `AWS_REGION` and `ANTHROPIC_AWS_WORKSPACE_ID`. It errors when no workspace ID turns up, and also when it needs a region and can't locate one. Check both variables, or override either one at creation. This Python example overrides the region:

```python
from anthropic import AnthropicAWS

client = AnthropicAWS(aws_region="us-west-2")
```

The `workspace_id` argument does the same for the workspace. TypeScript and PHP spell these options `awsRegion` and `workspaceId`, and Go uses `AWSRegion` and `WorkspaceID`. A region is unnecessary when you use an API key together with a base URL in `ANTHROPIC_AWS_BASE_URL`.